An investment committee member is asked to report on what established firms have said about putting AI into advisory work, especially on who stays responsible for the advice.

Anthropic's announcement of Claude for Financial Advisors, its suite of connectors and workflow skills for advisors, included statements from customers and ecosystem partners. Mercer Advisors, which builds family offices, said: "Claude helps our teams to work seamlessly across clients' financial lives, while judgment and accountability stay with the advisor."

BlackRock spoke to reach. It said its work with Anthropic "is an important step in our broader effort to bring BlackRock's portfolio intelligence and asset allocation expertise to more advisors to help them scale their business and build better portfolios."

Her report can attribute the point about accountability to Mercer Advisors and the point about wider access to portfolio expertise to BlackRock.